**Nightly batch-style job, nobody watching the screen. Claude's between-call notes are free if they never get rendered, right?**

They're billed either way. Progress updates, the short notes that supported models such as Claude Opus 5.5 write between tool calls, count as output tokens at their full length whether your app shows them or not.

Leaving the beta `thinking.display` value of `"updates"` unset on the Messages API changes only what you can read. By default the update's thinking block comes back empty, and the note is still charged. The visible text isn't the measure of cost either, because it's a summary of a fuller note. So an unattended job pays for each update that Claude writes, exactly as an interactive agent with a status line does.